**Q: Which events does the Salesforce Development plugin hook into?**

Six. The Salesforce Development plugin in the Claude marketplace includes hooks, each of which runs at a particular event. Three surround tool calls: `PreToolUse` runs before a tool call, `PostToolUse` runs after a tool call, and `PostToolUseFailure` runs after a tool call fails. Two mark the edges of a session, with `SessionStart` running when a session starts and `SessionEnd` running when it ends. The sixth, `Stop`, runs when Claude finishes responding.